`UpdateVault` is a broader IAM action than its name suggests. On Claude Platform on AWS it authorizes five Claude Managed Agents vault routes:

```text
POST   /v1/vaults/{id}
POST   /v1/vaults/{id}/credentials
POST   /v1/vaults/{id}/credentials/{id}
POST   /v1/vaults/{id}/credentials/{id}/archive
DELETE /v1/vaults/{id}/credentials/{id}
```

Granting it so that someone can edit a vault also lets that principal write, archive and delete the vault's credentials. Listing credentials or reading one is authorized by `GetVault`, not `ListVaults`.